Access tokens in MCP server answers are a data exposure to account for in self-hosted Claude Managed Agents. An MCP server can write an access token into an answer, for example a tool result, and the Managed Agents server that you run doesn't always strip it out. A token that stays becomes part of the session history. From there it reaches your inference provider (the service that answers model calls), your workers, your database, the database's backups, and anyone who can read the session.